An investment may turn out to have no value even though it is marketed as a holding in Anthropic. Changing the packaging does not remove the risk: a "forward contract," a tokenized security, a direct sale or some other mechanism all face Anthropic's transfer restrictions, which void transfers made without board approval. Anthropic says this kind of investment is likely what is on offer from any third party claiming to sell its shares to the general public.